**Memo: platform shortlist for a Claude Managed Agents project**

To: engineering leads

We plan to run agent sessions with Claude Managed Agents, whose Agents, Sessions, and Environments APIs are in beta. This requirement narrows the platforms first. Claude Managed Agents is offered through four routes: the first-party Claude API, Amazon Bedrock, Claude Platform on AWS, and Claude Models on Google Cloud (Anthropic managed). Microsoft Foundry and Claude Models on Google Cloud (Google managed) are not among them.

**The case for the first-party Claude API.** This is a new integration, which is one of the situations the first-party API is best for, along with full feature access and a direct relationship with Anthropic. We would get the latest models and features directly, and Anthropic would bill and support us.

**The case for a cloud platform.** Claude is also served through AWS, Google Cloud, and Microsoft Azure, integrated with each provider's billing and IAM (identity and access management). That route is best for existing cloud commitments, specific compliance requirements, or consolidated cloud billing. Finance has asked about consolidated billing, so it stays on the list. Feature availability and timing vary by platform, so every feature we depend on has to be checked on the platform we pick.

**Who would operate it.** Of the three cloud candidates, Claude Platform on AWS and Claude Models on Google Cloud (Anthropic managed) are Anthropic-operated, while Amazon Bedrock is partner-operated.

**Next step.** List the features the project needs and compare them against each candidate's feature availability before choosing.